**What MeisterTask is**

MeisterTask is a work management platform, according to its listing in the Claude marketplace on claude.com. The listing makes three claims about the product: it is hosted in Germany, it is "built on simplicity," and it brings a team's projects, tasks, and documentation together in one place. These are the listing's own descriptions of the platform that the MeisterTask integration connects to an AI assistant.